Before Claude Code changes anything, four things should be settled: whether the request is a question about current state that calls for investigation first, whether a detailed plan is needed ahead of implementation, what additional information is still missing, and how effectiveness will be tested. Anthropic's guide "Using CLAUDE.md files: Customizing Claude Code for your codebase" (November 25, 2025) presents these four checks as what a solid default workflow in a project's CLAUDE.md file should address.